The error type `WorkloadIdentityError` reports a failed Workload Identity Federation token exchange in the Anthropic SDK, and five languages use their own name for it:

| Language | Type |
| --- | --- |
| Ruby | `Anthropic::Credentials::WorkloadIdentityError` |
| Go | `error` |
| Java | `UnexpectedStatusCodeException` |
| C# | `WorkloadIdentityException` |
| PHP | `OAuthException` |

Every variant gives the HTTP status and the error details from the response body. The request ID is also available in all SDKs except C# and PHP, on the error, in the exception's response headers, or in the error's message.